Bugs and incidents in unfamiliar code used to be handed off by Anthropic developers, since getting up to speed on that part of the codebase took too much time. Anthropic reports that its engineers now take on such fixes and investigations themselves. It attributes this shift in what engineers are willing to attempt to their use of Claude Code.